CLI tooling for interceptors is one of the success criteria of the Model Context Protocol (MCP) Interceptors Working Group, as set out in its charter dated 2026-04-21. The tooling has two purposes: invoking interceptors and testing them. Interceptors are a proposed MCP primitive made up of validators, which inspect context and return pass/fail decisions, and mutators, which transform context payloads. In the charter's list of active work items, the CLI client had the status Ideating.